PlaceCall, a Claude marketplace plugin whose AI caller phones US businesses, has a way to handle questions that come up in the middle of a call. If the business asks something that the user's request didn't cover, PlaceCall asks the user in the chat. It then relays the user's answer to the call.